Anthropic's Learning output style went unshipped, but a version of it is available as a plugin. That version joins the Learning style with explanatory functionality and packages the result as a SessionStart hook, meaning its instructions to Claude are injected when a session begins. The plugin is titled Learning Style Plugin, and its files are in `plugins/learning-output-style` within the GitHub repository `anthropics/claude-plugins-official`.